Prefix matching is the one invariant behind prompt caching in the Claude API. A request reuses cached content only as far as its prompt matches from the beginning onward. The first change ends the match, and everything after that change is invalidated, even text that is unchanged. If a support bot's system prompt gains one new word, the conversation history rendered after it loses its cache as well. The other design rules for caching, including content order and breakpoint placement, follow from this constraint.